**Does a Claude export cover Duet and my monthly recaps?**

On the Pro, Max, and Ultra plans, a Claude data export (the copy of your account data that you request in settings) includes your Claude Duet chats, working notes, and scheduled tasks. Your files are left out, so don't treat the export as a backup of those.

Saved monthly recaps are part of the export as well, with some exceptions, which means you shouldn't assume that every recap you saved will appear in the download.